An IT administrator collects three tickets from developers whose chosen model refuses to run in Claude Code, each with different wording about data. Data retention and data sharing settings can block a model, and the wording shows where to look.

`In order to access this model, your organization or workspace must have data retention enabled` is resolved by switching to a model available under ZDR (zero data retention).

`data retention mode ... is not available for this model` concerns data retention on Amazon Bedrock.

`Access to this model requires data sharing to be enabled` concerns data sharing on Agent Platform.

The administrator sorts the tickets accordingly. The first developer changes to a model available under ZDR, the second ticket is a question of Amazon Bedrock data retention, and the third is a question of Agent Platform data sharing.